An ECDSA key on P-256 and a 3,072-bit RSA key would both suit a server certificate that you issue for a Claude Enterprise MCP tunnel, as long as neither is protected by a passphrase. The RSA minimum is 2,048 bits, and P-384 and P-521 are the other named curves allowed. Certificate and key are supplied as two PEM-encoded files:

```
tls.crt
tls.key
```